**Where the proxy's network address and user agent are recorded**

Running a self-hosted Agent Proxy means Anthropic logs the proxy's calls, noting things like when each happened, its status, the user agent, the network address it connected from, and sometimes the destination. IDs for the organization, environment, session, and account can appear too. This happens whether the session is a Claude Tag session or a claude.ai/code session. Setting a data retention period doesn't control these entries, and a copy may sit in Anthropic's analytics systems. They are known as service logs.